# `mfa_method` on `sso_login_succeeded` (Claude Compliance API)

`mfa_method` is a field of the `sso_login_succeeded` activity in Anthropic's Compliance API. That activity records a user successfully signing in with single sign-on (SSO), and it appears in the `data` returned by `GET /v1/compliance/activities`. The field is optional and nullable, and it has two string values: `"not_used"` and `"unspecified"`. An excerpt of such an activity, with other fields omitted:

```json
{
  "type": "sso_login_succeeded",
  "mfa_method": "not_used"
}
```